Anyone checking their Claude Code plugins from the deprecated `claude-code-plugins` marketplace has one plugin to uninstall rather than keep or replace, because it has been retired. The removal is done from the shell:

```bash
claude plugin uninstall claude-opus-4-5-migration@claude-code-plugins
```

As the command shows, the retired plugin is `claude-opus-4-5-migration`.